**Archive Environment authentication by platform (Claude API, beta)**

Archive Environment is shown with a different authentication method on each of three platforms:

- On api.anthropic.com, the Anthropic API key is sent as `Authorization: Bearer $ANTHROPIC_API_KEY`.
- On Claude Platform on AWS, the request is signed with AWS SigV4, and the workspace ID goes in the `anthropic-workspace-id` header.
- On Google Cloud (Anthropic managed), the Bearer token comes from `gcloud auth application-default print-access-token`, and the project and workspace ID are part of the URL path.

Every variant is a POST ending in `/v1/environments/$ENVIRONMENT_ID/archive`.